Suppose one project's figures for an earlier month went down and another's went up, while the organization-wide sum stayed the same. In Claude Platform's Usage and Cost Analytics API (in beta under the `analytics-usage-cost-2026-08-24` header), that pattern fits usage moving between projects, which is possible for some usage dated before December 15, 2026 (UTC). If the sum shifted as well, the underlying usage and cost numbers were revised after the fact, and the explanation lies in the API's data freshness rules.